**Q: We're considering the Statement Auditor agent from anthropics/financial-services, and my boss asked a fair question. Once it decides a batch of LP statements looks fine, who sends them out, the agent or a person?**

IR distributes the statements, and it does so after human sign-off. The Statement Auditor managed agent only recommends pass or hold. Anthropic's README for the template states this limit under the label "Not guaranteed": "this agent recommends pass/hold; IR distributes after human sign-off."

A pass from the agent is therefore a recommendation, not the final approval. The order is that the agent audits the pre-generated LP statements and recommends pass or hold, a human signs off, and IR then handles distribution.